**Producing a BUILD_PLAN.md for a user's own app**

A user who wants the long-horizon coding agent to build something other than the Canopy demo app needs an approved plan at `prompts/{name}/BUILD_PLAN.md`. Claude Code is to fill in every section of it from the user's answers about the app, the tech stack, and the key features, pages and data models, using `prompts/BUILD_PLAN_TEMPLATE.md` as the skeleton. Iteration continues until the user approves the result. Optionally, `prompts/{name}/EXAMPLE_TEST.txt` and `prompts/{name}/DEBUGGING_GUIDE.md` can be generated as well. This procedure is Path B of the onboarding flow in CLAUDE.md, in Anthropic's archived riv2025-long-horizon-coding-agent-demo repository.